**Worked example: which paths trigger hookify's sensitive-file rule?**

The hookify plugin in anthropics/claude-plugins-official, Anthropic's GitHub repository of plugins, ships an example rule at `plugins/hookify/examples/sensitive-files-warning.local.md`. The rule is named `warn-sensitive-files`, and it warns when an edited file may contain sensitive data. Whether the warning fires depends on a single condition:

```yaml
conditions:
  - field: file_path
    operator: regex_match
    pattern: \.env$|\.env\.|credentials|secrets
```

The condition is one list item with three keys. `field` names the value to inspect, which is the file's path. `operator` names the test, a regular expression match. `pattern` supplies the expression itself.

Splitting the pattern at each `|` gives four alternatives, and any one of them is enough:

1. `\.env$` covers a path that ends in `.env`. The backslash makes the dot literal, and `$` anchors the match to the end.
2. `\.env\.` covers a path with `.env.` somewhere inside it.
3. `credentials` covers any path containing that word.
4. `secrets` covers any path containing that word.

Applying these to some sample paths:

| Path | Result | Reason |
|---|---|---|
| `config/.env` | match | ends in `.env` |
| `.env.local` | match | contains `.env.` |
| `deploy/credentials.json` | match | contains "credentials" |
| `secrets/app.yaml` | match | contains "secrets" |
| `.envrc` | no match | none of the four alternatives applies |
| `src/main.py` | no match | none of the four alternatives applies |

The fourth row shows that a directory name counts, since the word can sit anywhere in the path. Because the only field tested is `file_path`, the rule decides from the path and has no condition on what the file contains.